**Which packages a Go ferry app imports**

A ferry timetable app is getting a Claude assistant that can check harbor weather. Typing the imports from memory, the developer ends the SDK's path at `anthropic-sdk-go` and assumes that this single import also covers building tools.

Both assumptions need fixing. The import path of the Anthropic Go SDK carries a `/v2` suffix, and the beta tool runner, which runs the tool use loop automatically, draws on two packages:

```go
import (
    "github.com/anthropics/anthropic-sdk-go/v2"
    "github.com/anthropics/anthropic-sdk-go/v2/toolrunner"
)
```

The first line supplies the `anthropic` types, such as `anthropic.BetaTool` and `anthropic.BetaToolRunnerParams`. The second supplies the helper that builds runner tools, `toolrunner.NewBetaToolFromJSONSchema`. Since `toolrunner` sits underneath the versioned path, `/v2` appears in both lines.